**Q:** We're moving our organization from Claude Desktop on third-party (3P) to Claude Enterprise. I told the team that their decks and mockups will come along automatically. Was I wrong?

**A:** Yes. The migration to Claude Enterprise leaves out designs and decks made with Design and Slides. It also leaves out the design systems (brand folders of colors, type, logos, and rules) that users added on the computer.

Before you move, have users export the designs and decks they need to files by opening each one and clicking **Export**. The originals stay on the computer.